**Q: Got `--bg and --print conflict` from Claude Code. If I remove `-p`, how does it receive my prompt?**

`--bg` takes the prompt as its positional argument, so `-p` isn't needed to deliver it. This is the complete command for a background session that you attach to later with `claude agents`:

```bash
claude --bg "<task>"
```

If what you wanted was a non-interactive run that prints the result, with no background session, drop `--bg` and keep `-p`:

```bash
claude -p "<task>"
```

Either command clears the conflict, which arises only when `--bg` shares a `claude` invocation with `-p` or `--print`. The conflict message appears in Claude Code v2.1.198 or later.